**What arguments does `client.beta.environments.create` take? The Claude Agent SDK never asked me for anything like it.**

Pass a `name` and a `config`. Claude Managed Agents (beta) runs the agent in Anthropic's infrastructure, and you create an environment with the networking and runtimes your agent needs. This Python example makes a cloud environment with limited networking and package managers allowed, then starts a session for an existing `agent`:

```python
environment = client.beta.environments.create(
    name="weather-env",
    config={
        "type": "cloud",
        "networking": {"type": "limited", "allow_package_managers": True},
    },
)

session = client.beta.sessions.create(
    agent={"type": "agent", "id": agent.id, "version": agent.version},
    environment_id=environment.id,
)
```

The link between the two calls is the environment's `id`, which goes into the session's `environment_id` parameter. One environment serves many sessions, so create it once and keep that `id`.